# How to turn on the Files API for self-hosted Claude Managed Agents on Kubernetes

The Files API is in preview on self-hosted Claude Managed Agents servers. On Kubernetes it uses a bucket as its file store, which holds the contents of each file.

**1. Create the bucket.** Make it private and keep nothing else in it. Add no rules that delete, archive, or lock objects. On AWS, use the same account as your server's identity.

**2. Grant access to the server's workload identity.**

- Amazon S3: permission to get, put, delete, and list objects, and to abort multipart uploads
- Google Cloud Storage: the Storage Object User role
- Azure Blob Storage: the Storage Blob Data Contributor role

**3. Edit the server values file.** Name the store and add 1 GiB of memory. This Google Cloud Storage version starts from the chart's default memory:

```yaml
server:
  resources:
    requests: {memory: 2560Mi}
    limits: {memory: 7Gi}
  config:
    files:
      store: {backend: gcs, gcs: {bucket: <bucket>}}
```

For S3 the value of `store` is `{backend: s3, s3: {bucket: <bucket>, region: <region>}}`, and for Azure it is `{backend: azure, azure: {account: <account>, container: <container>}}`.

**4. Apply the change, then read the store test.** Every server tests its store at startup:

```bash
kubectl -n cma-server logs -l anthropic.com/role=server --tail=-1 | grep 'file store'
```

A ready store logs `the file store works: the server wrote, read and deleted an object`. With `the file store failed its check`, read that line's `error` field for the cause. If neither line shows, read the logs to check that the server started.

These steps do not yet move files in and out of sandboxes. On Kubernetes, copying is turned on separately, unlike Docker Compose, where it begins as soon as the Files API is on. Workers that you start yourself need another way to move data.